**We found a dozen things in our harness that might invalidate Claude's thinking blocks. How should we prioritize?**

Sort each cause into a severity tier before planning work. This applies to Claude API models with preserved thinking, such as Claude Fable 5.2, where editing earlier history invalidates later `thinking` blocks. There are five tiers: 0 is fine (not an edit), 1 is accidental, 2 is fixable, 3 is recurring, and 4 is stop.

Tiers 0-2 are one-time matters: apply the fix once and the harness stops breaking (tier 0 needs no action). Tiers 3-4 keep costing you, because they recur on every conversation that reaches them. Measure those before deciding what to do about them.